**A quarterly activity pull returns only one month**

Wen maintains a script at a housing agency that gathers Claude for Government activity for a quarterly operations summary. The script asks for ninety days of events. It finishes without an error, yet the output holds nothing older than about a month, and Wen has spent an afternoon hunting for a bug in the date handling.

The script is running into a limit of the Compliance API, the Claude for Government API that returns activity events. Release 2026.10.14.1 changed it to return only the most recent 30 days of activity. Requests reaching further back still succeeded, but they returned only events from the last 30 days.

A successful response therefore does not show that the full range came back. To cover a quarter, Wen has to run the pull at least every 30 days and keep the results.